On Friday afternoon a science teacher collects a quiz from 30 students and knows the evening is gone. Report season is also approaching, with a written paragraph due for each child. He asks a colleague whether any tool has shortened both chores.

His colleague points to Dolly, a platform for UK teachers that uses Claude in Amazon Bedrock. According to Anthropic's Dolly case study, marking quizzes for a class of 30 used to take teachers 1.5 to 2 hours; with Dolly it became instant, and each student received detailed feedback. Co-founder and CTO Owen Morgan put it this way: “What used to take hours now happens in seconds.”

For reports, the case study records a 50% reduction in report writing time, achieved with AI-generated narrative summaries.